A logistics company runs its parcel-tracking assistant on AWS, and the security team wants access to Claude governed the way the team governs everything else, through AWS policies. The developer asks which names belong in such a policy.

Claude Platform on AWS uses AWS IAM for access control. Each API route is tied to an IAM action, so permitting or refusing a call comes down to allowing or denying the matching action. All of these actions live under the service prefix `aws-external-anthropic`, and the resource type is `workspace`.

The tracking assistant sends its prompts to `POST /v1/messages`. The action for that route is `CreateInference`, which a policy spells out with the prefix in front:

```text
aws-external-anthropic:CreateInference
```

Other routes, such as those for files, batches or sessions, have actions of their own under the same `aws-external-anthropic` prefix.